Domain lists for `web_search` and `web_fetch` in Claude Managed Agents (`allowed_domains` and `blocked_domains`) turn away several kinds of entry:

- IP addresses, whatever their form
- bare TLDs and registry suffixes, such as `com` and `co.uk`
- single-label names, such as `intranet`
- `localhost`, and hosts that end in `.localhost`, `.local`, `.internal`, `.localdomain` or `.invalid`
- non-ASCII domains, which have to be written in `xn--` Punycode instead

An agent create or update request containing any of these fails with a 400 `invalid_request_error`.